**Questions and Answers on Running a Sale with the process-letter Skill**

These answers describe the process-letter skill, found in the Investment Banking plugin in Anthropic's anthropics/financial-services repository, which drafts correspondence for sell-side M&A processes.

*How long should buyers get to respond?*
The skill's guidance is that deadlines should be firm but reasonable. It gives 2-3 weeks as typical for an indication of interest (IOI), the first-round submission, and 3-4 weeks as typical for final bids.

*Where does the deadline appear in the first letter?*
It appears in Submission Details, which gives the deadline's date and time along with where to send the IOI and in what format. The Process Overview section carries the wider timeline, the key dates and the expected number of rounds.

*What else is in that letter?*
An initial process letter or set of IOI instructions has six sections in all. The other four are the Introduction (the opportunity and the seller's objectives), IOI Requirements, the Confidentiality Reminder (the NDA and data room access) and Contact Information (banker contacts for questions).

*What happens at a management presentation?*
The typical agenda that the skill gives runs through overview, financials, operations, growth and Q&A. Its ground rules cover no recording, confidentiality and a format for questions.

*How does the deal team keep track of the letters?*
The skill recommends a log of who received each letter and when, and notes that this log becomes the process tracker.